The Requests tab collects connector requests from members of a Claude Team or Enterprise organization. It sits under Notifications in Organization settings, or on the Home page if the organization has one. For each request, an Owner or Primary Owner can approve it, which adds the connector for the organization, decline it, or decline it and block the connector so that no one else can request it until an owner adds it. A request for an already-added connector should be declined, because approving fails with "That connector is already installed."